**Decision record: getting a regional endpoint for Claude on Google Cloud**

**Context.** Our project calls Claude through Claude Models on Google Cloud (Anthropic managed), which we set up from the option labeled **Anthropic managed** in the Google Cloud console. One team wants to try a regional endpoint for a new service.

**Finding.** The location for the Anthropic managed offering is `global`. Multi-region and regional endpoints, along with a global one, are part of Claude Models on Google Cloud (Google managed). That offering's requests go to one of these Agent Platform hosts:

- `aiplatform.googleapis.com`
- `aiplatform.us.rep.googleapis.com`
- `aiplatform.eu.rep.googleapis.com`
- `{region}-aiplatform.googleapis.com`

**Decision.** The new service uses the Google managed offering. Existing services remain on Anthropic managed.

**Work that follows.**

*Enable a service.* Google managed needs the Agent Platform API, `aiplatform.googleapis.com`, turned on for the project. In the Google Cloud console, the team finds this offering as Claude models in Model Garden.

*Grant access again.* Our developers hold `roles/claude.user`, which, like `roles/claude.admin` and `roles/claude.viewer`, grants access to the Anthropic managed offering. Google managed access comes from Agent Platform IAM roles. Both offerings use Google Cloud credentials, yet each is granted on its own.

*Check features.* Feature support is documented separately for each offering. The team lists the Claude features that the new service depends on, opens each feature's page, and confirms that its **Availability** section, which names every supporting offering, includes Claude Models on Google Cloud (Google managed).